**Troubleshooting: `str_replace` finds too many matches, or none**

*Applies to:* applications that implement Claude's text editor tool (`str_replace_based_edit_tool`, type `text_editor_20250728` for Claude 4 and later models) on the Messages API.

*Background.* With the `str_replace` command, Claude supplies existing text in `old_str` and its replacement in `new_str`. The match has to be exact. Your application is responsible for confirming that the old text occurs exactly once, and for returning an appropriate error message whenever it doesn't.

*Symptom 1: the text occurs in several places.* Suppose `old_str` is a short line that appears three times in the file. Editing on that basis risks unintended changes, so answer with an error that gives the count and asks for a more specific match:

```json
{
  "role": "user",
  "content": [
    {
      "type": "tool_result",
      "tool_use_id": "toolu_01A09q90qw90lq917835lq9",
      "content": "Error: Found 3 matches for replacement text. Please provide more context to make a unique match.",
      "is_error": true
    }
  ]
}
```

*Symptom 2: the text occurs nowhere.* Nothing in the file equals `old_str` exactly. Send the same structure, still with `"is_error": true`, and set `content` to something like "Error: No match found for replacement. Please check your text and try again."

*How to tell them apart in Python.* Read the file as UTF-8 into `content` and count occurrences of the old text before writing anything:

```python
count = content.count(old_text)
if count == 0:
    return "Error: No match found"
elif count > 1:
    return f"Error: Found {count} matches"
```

Only when the count is one should the handler go on to write `content.replace(old_text, new_text)` and report "Successfully replaced text". The strings returned for the two failing branches belong in the `content` field of an error `tool_result`.